# Troubleshooting: 404 from the Claude Code Managed Settings Configuration Endpoint

**Symptom.** An administrator calls `GET /v1/organizations/claude_code/managed_settings/configuration` on the Claude API, expecting the organization's Claude Code managed settings mode and RBAC Group order, and receives `404` even though the path is spelled correctly.

**Cause 1: the beta header is absent.** Get Claude Code Managed Settings Configuration is a beta endpoint, and it answers `404` to any request that lacks this header:

```
anthropic-beta: ce-claude-code-managed-settings-2026-10-06
```

The header takes an array of beta values. A client that already sends other betas still fails unless this exact value is one of them, so inspect what is actually sent and compare it character by character, date suffix included.

**Cause 2: the organization is not enabled for the beta.** The same `404` comes back when the header is right but the calling organization has not been enabled. The Claude Code Managed Settings API is open to Claude Enterprise organizations only. Both causes produce one status code, so rule out the header first and then look at the organization.

**A header that is not required.** `anthropic-version` is an optional string on this endpoint. Of the two `anthropic-` headers, only `anthropic-beta` must be present.

**Also worth checking: the key.** While reviewing the request, confirm the credential. This endpoint accepts an Admin API key created at the organization level, and the key needs the scope `read:claude_code_managed_settings`.